The workflow of the Claude for Manufacturing `onboarding` skill begins by finding the plant setup. From the task's own folder, and never by using `cd` to move into the plugin, Claude runs:

```
python3 -I <this skill's folder>/../../shared/scripts/plant_setup.py find
```

Claude then carries out the script's `setup_page_first` step and reads any existing profile at `profile_path` and any rates at `rates_path`. A reconfigure starts from those existing files.